**Q: What headers and settings does a bare-bones Zoom Video SDK program on Windows need?**

The minimal example in the Zoom plugin for Claude includes `windows.h` and three SDK headers, uses the `USING_ZOOM_VIDEO_SDK_NAMESPACE` macro, and sets the domain to `L"https://zoom.us"`. Its session context carries a session name, a user name, a token (a JWT) and `audioOption.connect = false`.

```cpp
#include <windows.h>
#include "zoom_video_sdk_api.h"
#include "zoom_video_sdk_interface.h"
#include "zoom_video_sdk_delegate_interface.h"

USING_ZOOM_VIDEO_SDK_NAMESPACE
```

Inside `main()`, the structures are filled like this:

```cpp
ZoomVideoSDKInitParams params;
params.domain = L"https://zoom.us";

ZoomVideoSDKSessionContext ctx;
ctx.sessionName = L"test";
ctx.userName = L"Bot";
ctx.token = L"your-jwt";
ctx.audioOption.connect = false;
```

The delegate, which receives callbacks, overrides `onSessionJoin()` and `onError(ZoomVideoSDKErrors err, int detail)`, with all other methods implemented as empty. A Windows message loop follows `joinSession()`.